**Asking for higher rate limits on Claude Platform on AWS**

Looking at limits on the Claude Console **Rate limits** page involves no IAM action check on Claude Platform on AWS, yet asking for an increase does. A principal who uses **Request higher limits** needs the Admin role, one of the two Console roles, plus IAM permissions. Having the button appear depends on `ListAccountRateLimitIncreaseRequests`. Submitting the request depends on `CreateAccountRateLimitIncreaseRequest`.